Reading, changing or removing one person's membership in a workspace uses the path /v1/organizations/workspaces/{workspace_id}/members/{user_id}. GET and POST there give a `WorkspaceMember`, while DELETE gives a `MemberRemoveResponse`. The Anthropic Python SDK names these operations `retrieve`, `update` and `remove` on `client.organization.workspaces.members`. The user ID leads each call, and the workspace ID is accepted only in the keyword form `workspace_id=`.

```python
# client is the SDK client; params holds keyword parameters
members = client.organization.workspaces.members
members.update(user_id, workspace_id=workspace_id, **params)
```